About 1/15 of the price per answer, with a score within a point: that is how a small model reading a prebuilt knowledge wiki compared with a larger model searching raw documents without one. The same small model gained about 3 points over its own result when it had to search the documents directly. These are benchmark figures reported in the README of the knowledge-wiki quickstart, a Claude Managed Agents tutorial in anthropics/claude-quickstarts. The two benchmark models go unnamed in that claim, while the tutorial's default models are Claude Haiku 5.5 (reading agents) and Claude Sonnet 5.5 (lead agent and baseline).